**Choosing a cloud after the playbooks are already written**

An airline catering firm has packaged its menu-planning playbooks for Claude and is now deciding where to run the app. The developer must report which options keep the playbooks working and whether any has a catch.

The playbooks are Agent Skills, packages of instructions and resources that Claude uses when relevant. The feature is stable on four platforms:

* Claude API
* Claude Platform on AWS
* Claude Models on Google Cloud (Anthropic managed)
* Microsoft Foundry

Foundry carries two conditions. Skills work there only on deployments hosted on Anthropic, and the skill version download endpoint is not supported:

```
GET /v1/skills/{skill_id}/versions/{version}/content
```

The developer's report lists all four as viable. It adds that picking Foundry means using an Anthropic-hosted deployment and going without that download call.